**The Zoom plugin's zoom-apps-sdk skill folder has both a RUNBOOK.md and a SKILL.md. I assumed the runbook is a required file that the skill needs in order to work. Is that right?**

No, the runbook isn't required. `RUNBOOK.md` in the `zoom-apps-sdk` skill of the partner-built Zoom plugin, found in the anthropics/knowledge-work-plugins repository, is the Zoom Apps SDK 5-Minute Preflight Runbook. It describes itself as an operational convention that is recommended, not a required skill file. The agent-skill standard entrypoint is `SKILL.md`, which also serves as a navigation convention for larger skill docs.

The runbook's job is practical. You work through it before starting deep debugging, because it is designed to catch common Zoom Apps integration failures quickly.